A freelance web developer looks at her monthly spending on an AI coding tool and cannot explain it. She knows roughly how many tasks she finished, but she has no picture of what inside each working session consumed the money, and she would like an explanation she can watch on her own schedule.

Anthropic's webinar "Maximizing Value from Claude Code" covers that question and is available on demand. It walks through where the tokens of a Claude Code session actually go, in three parts. The first is what decides the price of a token. The second is what decides how many tokens get sent. The third is the handful of habits and settings that separate an efficient session from a wasteful one. She can watch it when a project leaves her a free hour and compare what it describes with her own sessions.